**Where resources, tools and prompts come from in MCP**

A database on the local machine, a set of files under Git, and an external API on the internet can each be made available to an AI application through the Model Context Protocol (MCP). In every case an independent, narrowly focused component offers resources, tools and prompts via MCP primitives, and it is required to respect security constraints. Whether it runs locally as a process or remotely as a service, specification version `2026-07-28` names this component a server.